To send a first message to Claude Opus 5.6 from Python on Claude Platform on AWS, supply a model ID, a `max_tokens` value and a list holding one user message. The object that carries the call is the beta client `AnthropicAWS`, imported from the `anthropic` package. Created without arguments, it takes its region and workspace ID from environment variables.

```python
from anthropic import AnthropicAWS

client = AnthropicAWS()
reply = client.messages.create(
    model="claude-opus-5-6",
    max_tokens=1024,
    messages=[{"role": "user", "content": "Hello!"}],
)
print(reply)
```